A new financial analyst signs in to Claude with her company login and reads "Account creation is blocked." A friend at another firm had a different experience: his login worked, but he found himself in a free personal account rather than his employer's workspace.

Both outcomes can come from a Microsoft Entra ID email mismatch, on Claude Enterprise plans or Console organizations using SCIM provisioning (Team plans have no SCIM). The person authenticates through single sign-on (SSO), but the email differs from the one SCIM provisioned, so Claude finds no matching account.

The organization creation setting decides what happens next. When it is restricted, which is recommended, the person is blocked entirely. When it is not restricted, the person bypasses the organization and creates or lands on a free personal account. In either case an administrator needs to align the SCIM email mapping with the SSO email claim.